Paying twice to cache the same conversation is the usual penalty for moving a refused request from one Claude model to another. Claude Platform removes that penalty through a token that arrives with the refusal, though not every refusal has one. Attach it to the retry, and billing treats the new model as the one that held the conversation from the first turn. This mechanism is called fallback credit; it is a Messages API feature in beta, enabled with `fallback-credit-2026-07-01`.